Prompt suggestions in Claude Code appear in the prompt input. When you first open a session, Claude Code shows a grayed-out example command picked from your project's git history, so it reflects files you've worked on recently. After Claude responds, Claude Code can suggest your next prompt based on the conversation history, such as a follow-up step from a multi-part request or a natural continuation of your workflow. In interactive sessions that don't fetch feature flags, such as those on a third-party provider, suggestions are off by default.